**We use Claude through AWS on one team and Google Cloud on another. Where do we audit Files API requests on each?**

On both platforms you turn on the cloud provider's own logs.

For Claude Platform on AWS, enable AWS CloudTrail data events. For Claude Models on Google Cloud (Anthropic managed), enable Data Access logs in Cloud Audit Logs.

The Google Cloud team has one gap to cover: Data Access logs can miss actions taken in the Claude Console. To capture those, turn on the Compliance API and read its Activity Feed, which records Files API uploads, content downloads and deletions made from the Console. The feed keeps nothing from periods when the Compliance API was off, so enable it before depending on it.